**I planned to fill the Result column with raw seconds and compare them against the baseline I ran at the start. Any problem with that for a Claude API latency search?**

Yes: the comparison has to come from the same pass. In a measured latency search, which weighs many changes on an eval, a pass runs a set of configurations (combinations of model, effort and thinking) over the same tasks, interleaved, and the baseline, your current setup, is always among them.

The Result column of the options table gives each lever's ratio to the baseline of the pass it ran in, together with the interval on that ratio. Quality comes next, then cost per task. A baseline figure from an earlier pass isn't the denominator, and a ratio reported without its interval is incomplete.